No secret to create, no identity provider to select, and no client authentication step: this is what setup looks like for one kind of app that supports signing in with Claude (beta). It applies when your software is a CLI, a mobile app, or a desktop app and you run no server behind it. In the Claude Console, register such an app as a public client.